**Authentication to the Claude API: the methods to compare**

Authentication is how an application or developer proves its identity to the Claude API, and Claude Platform offers four methods to weigh: API keys, App Attest, Workload Identity Federation, and CLI sign-in. Of these, App Attest is the one for iOS and macOS apps that call the API directly from the device. It works only for requests sent to `api.anthropic.com`, needs a physical device with a Secure Enclave, and is reached through the Claude for Foundation Models Swift package, a beta that requires the OS 27 betas.